**Timing of `ClaudeSDKClient.query()` with an async iterable (Python Agent SDK)**

`ClaudeSDKClient.query()` in the Python Agent SDK does not make Claude Code wait for an async iterable to finish. Claude Code begins responding to the first yielded message as soon as that message arrives, and `receive_response()` stops at the `ResultMessage` that ends that response. Two practices follow: place everything Claude should read before answering in one message, and give each `query()` call its own `receive_response()` loop.

```python
# Inside an async with ClaudeSDKClient() as client: block
await client.query(message_stream())  # generator yields one complete message
async for message in client.receive_response():
    print(message)
```